**Quick questions, drafting, and access to past chats in Claude for Government**

Members who ask Claude quick questions or draft text in Claude Desktop depend on one Claude for Government switch, and so does their ability to reopen earlier chats, which they cannot open while Chat is unavailable. That switch is **Chat in Claude Desktop**, enabled by default on the **Config** page. Beginning November 10, 2026, disabling it does nothing for members on Claude Desktop 4.29.0 or later whose settings give them Cowork, where Claude handles longer tasks on its own.